**Code review: scoring function for a spam-filter eval (Python)**

The app uses the Claude API to mark forum posts as spam or not spam. The pull request scores its eval like this, where `True` means spam:

```python
def score(preds, labels):
    return sum(p == y for p, y in zip(preds, labels)) / len(labels)
```

**Comment 1.** The dataset has labeled positives (spam) and labeled negatives (legitimate posts), as an eval dataset should. This function discards that structure by reducing everything to one pass-rate. Please keep the two groups apart.

**Comment 2.** For classification, report the confusion-matrix family: precision and recall on the positives, specificity on the negatives, and the false-positive rate, each separately and next to accuracy. Suggested replacement:

```python
def score(preds, labels):
    pairs = list(zip(preds, labels))
    tp = sum(p and y for p, y in pairs)
    fp = sum(p and not y for p, y in pairs)
    fn = sum(y and not p for p, y in pairs)
    tn = len(pairs) - tp - fp - fn
    return {
        "accuracy": (tp + tn) / len(pairs),
        "precision": tp / (tp + fp) if tp + fp else None,
        "recall": tp / (tp + fn),
        "specificity": tn / (tn + fp),
        "false_positive_rate": fp / (fp + tn),
    }
```

**Comment 3.** We plan to compare prompt rewrites with this eval. A rewrite can come out ahead on accuracy while giving up recall to gain precision, so that more spam slips through, or while moving the false-positive rate, so that a different share of real posts gets flagged. The original function would show neither change.

**Comment 4.** Give each returned metric its own column in the report. The forum's owner can then see the tradeoff and decide whether missed spam or wrongly flagged posts is the bigger problem.